To match what the terminal already did, Claude Code 2.1.302 switched one type of subagent on by default across four other surfaces: the desktop app, VS Code, the Agent SDK and `claude -p`. Anyone who does not want it can set `CLAUDE_CODE_FORK_SUBAGENT=0`, and `claude mcp serve` never offers it at all. The type in question is the fork subagent, written as `subagent_type: "fork"`.